For a capstone project, a computer science student has written separate functions for settings, sign-in and shutdown of a Zoom bot, and he wants to know what order the program's entry point should call them in. The example `main()` in the partner-built Zoom plugin's skill for the Zoom Meeting SDK for Windows shows an order. It first calls `CoInitialize(NULL)` to initialize COM, which the SDK uses along with Windows messaging for async callbacks. Next it loads config, initializes the SDK and authenticates with a JWT token. The Windows message loop, which dispatches the SDK's callbacks, then runs until exit. Last, it cleans up the SDK and calls `CoUninitialize()`.

```cpp
int main() {
    CoInitialize(NULL);

    LoadConfig();
    InitMeetingSDK();
    AuthenticateSDK(sdk_jwt);

    MSG msg;
    while (!g_exit) {
        while (PeekMessage(&msg, NULL, 0, 0, PM_REMOVE)) {
            if (msg.message == WM_QUIT) {
                g_exit = true;
                break;
            }
            TranslateMessage(&msg);
            DispatchMessage(&msg);
        }
        std::this_thread::sleep_for(std::chrono::milliseconds(100));
    }

    CleanSDK();
    CoUninitialize();
    return 0;
}
```